A platform engineer at a logistics company decodes a test sign-in token and finds roles for several applications bundled together. Only the roles for one application should count as groups in the Claude apps gateway. He was about to select the right entry by its friendly name.

The `oidc.groups_jsonpath` key in `gateway.yaml`, used in place of `groups_claim`, can pick one entry from such a list. This pattern reads role names from the entry whose `resource_id` is `<id>`:

```yaml
oidc:
  groups_jsonpath: $.user_authorization[?@.resource_id=='<id>'].permissions[*].name
```

He replaces the field names and `<id>` with the ones his identity provider (IdP) uses. He also drops the friendly-name idea: filtering on an ID that the IdP assigns, rather than a display name, keeps other applications' roles from counting as groups. Each gateway replica needs v2.1.331 or later, since an older gateway fails to boot with this key.